**What one entry in a Bedrock memory's history looks like**

A memory kept in a memory store on Amazon Bedrock has a history made up of entries, and each entry captures exactly one change together with who was responsible for it. A developer who calls the Retrieve a Memory Version endpoint of the beta Claude API, supplying a `memstore_...` ID and a `memver_...` ID, receives one of these entries. The type name for that returned entry is `BetaManagedAgentsBedrockMemoryVersion`.